A marketing analyst can see a table owned by the sales team's project, yet his query fails with `403 accessDenied`. The bigquery-api skill of the bigquery plugin (anthropics/claude-tag-plugins) explains the likely cause in its BigQuery REST API reference: two projects can be involved in one query.

The project in the URL, as in `/projects/{p}/jobs`, is the billing project. It pays for the query and needs the `bigquery.jobs.create` permission. The data can live in a different project, which the SQL reaches through fully-qualified table names. A `403 accessDenied` often means permission exists on one of these projects but not the other. The analyst therefore checks both sides: whether he has `bigquery.jobs.create` on the project he put in the URL, and whether he has access in the project that holds the sales table.